At a wealth-advice firm, Beatrice keeps a cheat sheet of exact function names in her Claude assistant's prompt, and it goes stale whenever a colleague renames something. Embedding-based semantic tool search, from the Claude Cookbook's Python recipe "Tool search with embeddings", lets lookups run on descriptions of a need instead. The recipe, which sets its model to `claude-sonnet-5-5`, gives Claude a single `tool_search` tool whose `query` is a natural-language description, such as "I need to check the weather" or "calculate investment returns", rather than an exact tool name.

This works because queries and tools are both converted into embeddings, vectors that capture meaning, and then ranked by similarity. In the recipe's test, "I need to check the weather" ranked `get_weather` first with a similarity of 0.560. Beatrice would embed each tool's name, description and parameters, then let queries in everyday language replace her sheet.